**I want to run a script right before Claude Code summarizes my conversation. Is there an event for it?**

Long sessions get condensed and I'd like to react on either side of that.

**Answer:** The process is called compaction: when Claude's context window fills up, the conversation is summarized to free space, and important details can be lost. Two hook events bracket it. `PreCompact` fires before context compaction, so attach your script there. `PostCompact` fires once compaction has completed.

If your real goal is to put key reminders back into Claude's context afterward, a `SessionStart` hook with the `compact` matcher does that. Claude Code adds the plain text that such a command writes to stdout to Claude's context.